**The three credentials in a Claude Code LLM gateway rollout**

Three credentials appear in an LLM gateway rollout for Claude Code:

- **Provider credential**: configured on the gateway, which forwards it to the upstream provider. It never appears in client commands.
- **Gateway administrative credential**, written `<gateway-key>`: held by the administrator, if the gateway product issues one for its admin or test interface.
- **Developer key**, written `<developer-key>`: issued by the gateway to each developer.

The rollout's checkpoints use these placeholders so you can tell which credential is at fault when something fails.